Existing code that extracts text from a Claude Messages API response carries over to message threads (beta), where the server briefly keeps the conversation. Python reads it with `for block in reply.content: if block.type == "text": print(block.text)`, after `reply = thread.send({...})`. TypeScript (`@anthropic-ai/sdk` 1.2.0 or later) adds one detail: getting the reply takes an `await` on every turn, but setting up the helper takes none. The method that yields the reply in both languages is the thread helper's `send`.

```typescript
const thread = client.beta.messages.thread({ model: "claude-opus-5-6", max_tokens: 16000 });
const reply = await thread.send({ role: "user", content: "Where is my order?" });
```